`refusing to apply` is what `./agents/setup.sh` prints in the road trip planner quickstart (anthropics/claude-quickstarts) when a resource recorded in `claude-lock.json` was changed, archived, or deleted in the Console. The lockfile stores the IDs of the Claude Managed Agents resources that `ant apply` created. The plan says which resource is affected and why. A forced apply overwrites the edit or creates a replacement, and setup is re-run afterwards:

```bash
ant apply --force agents environments vaults
./agents/setup.sh
```